A privileged email does not make everything attached to it privileged: a spreadsheet of sales numbers that is independently non-privileged stays that way even if the message carrying it is protected. Attachments therefore get their own analysis, with the designation retained unless the attachment is confidently not privileged and a flag added wherever the answer depends on a subjective judgment. Claude is given this instruction by the privilege-log-review skill, found in the litigation-legal plugin of Anthropic's claude-for-legal repository.